Retirement of Claude Haiku 4.5 is set for no sooner than October 15, 2026. The wording gives a lower bound and not a fixed shutdown day: the model will not be retired before that date, and the exact day is left open. Counted from its release on October 15, 2025, the bound falls exactly one year later. Claude Haiku 4.5 holds the status Active (legacy), and Claude Haiku 5.5 is the model that developers should consider migrating to.